**Why a pinned marketplace stays put while other plugins change silently**

An administrator may notice that some plugins change version with no prompt or notice during local Code sessions, while a pinned marketplace never moves. Both behaviors are expected in Claude Desktop on third-party (3P) from version 7.37095.0. Claude Code silently updates any plugin whose marketplace has auto-update turned on. The marketplace that stays at its pin is one that the administrator listed in `allowedPluginMarketplaces`, because Claude Code leaves the marketplaces in that key alone.